Suppose your MCP tunnel in Claude Enterprise is already running, the setup component created its certificate authority (CA), and you revoked the setup token afterward. Now a forward proxy that intercepts TLS is being put in front of it. Running setup again later can fail unless the images include the forward proxy's CA, so the missing token is no reason to skip `tunnel-gateway`. Treat the install as one with a setup token when you select the images to build.